A bike-share operator runs a Claude-powered assistant that helps mechanics diagnose faults, and it is testing two models to lower its Claude API bill. The test script fills the "model" column of its results table by copying the value from the settings file. That column shows what the team meant to run, and nothing more.

Each configuration under test, called an arm, needs its serving identity verified before its numbers are believed. The script should therefore take the model id from the API response and store that value with the arm's results. If the id in the responses differs from the one the team intended, the score and cost in that row do not describe the configuration they wanted to measure. This recorded id is one of the wiring receipts that an arm needs before it counts as evidence.